Interns at a civil-engineering consultancy are experimenting with a drawing-notes extractor on the Claude API, in the same organization that serves the firm's bid-writing assistant. To keep the experiments contained, a senior developer has written a proxy script that counts the interns' calls and cuts them off.

Claude Platform has a setting for this. The Claude API enforces its service-configured limits, the ones set by the service itself, at the organization level, so they cover both projects together. In addition, an organization can set user-configurable limits for its workspaces.

With the interns' project in its own workspace, the developer can set a limit on that workspace and let the platform do the containing. The organization-level limits remain enforced, and the workspace limit is an additional control that the firm chooses for itself.